# How to fetch every member of an organization with the Claude Compliance API

The List organization users endpoint of the Claude Compliance API returns members in pages, so a full roster can take several requests. These steps use curl.

**1. Send the first request.** Put the organization's UUID in `ORG_UUID` and the compliance API key in `ANTHROPIC_COMPLIANCE_API_KEY`. The key travels as a Bearer token in the `Authorization` header.

```bash
curl https://api.anthropic.com/v1/compliance/organizations/$ORG_UUID/users \
    -H 'anthropic-version: 2026-10-21' \
    -H "Authorization: Bearer $ANTHROPIC_COMPLIANCE_API_KEY"
```

**2. Choose a page size if the default doesn't suit.** With no `limit` query parameter, a response holds at most 500 results. The parameter accepts numbers from 1 to 1000, so `limit=1000` gives the largest page.

**3. Read the three response fields.** Collect the member objects from the `data` array. Then check `has_more`, the boolean that tells whether more records exist past this set, and `next_page`, which is either a string token or null.

**4. Request the next page.** When more records remain, send the `next_page` value back as the `page` query parameter:

```bash
curl -G https://api.anthropic.com/v1/compliance/organizations/$ORG_UUID/users \
    --data-urlencode "limit=1000" \
    --data-urlencode "page=$NEXT_PAGE" \
    -H 'anthropic-version: 2026-10-21' \
    -H "Authorization: Bearer $ANTHROPIC_COMPLIANCE_API_KEY"
```

**5. Repeat until `has_more` is `false`.**

The token is opaque, which means that its contents are not meant to be read by clients. Pass it back exactly as received and never parse or interpret it, because its format may change without notice.